When the organization policy fails to load as Claude Code starts, some sessions go without one tool until the policy arrives. This applies to Team plan sessions, Enterprise plan sessions, and any session where Claude Code cannot tell which plan the sign-in belongs to. Released on September 29, 2026 in Claude Code 2.1.285, the behavior holds back the WebFetch tool.